Claude Agent is the first third-party coding agent that JetBrains made available directly inside its IDEs, according to Anthropic's customer case study on the company. JetBrains develops IntelliJ IDEA, PyCharm and other integrated development environments, which the case study says are trusted by more than 15 million developers worldwide. Using Claude Agent in these IDEs requires no additional plugins and no additional subscriptions.